**What a passing on-device policy check means in Claude Desktop**

The on-device policy check in Claude Desktop 5.1231.0 or later asks Claude Code whether it applies the managed policy values that Claude Desktop sent. It passes when Claude Code applies at least one of those values, and not necessarily all of them. A pass therefore isn't proof of full enforcement. Claude Code can still leave out part of the organization's policy even though the Code session shows no message and the collector receives no event.